**Request hook: Python wiring with Playwright**

The request hook is the function an automation library calls ahead of each browser request. In a driver for Anthropic's beta browser toolset, have it call the same check as your URL policy, so the rules exist once. Here `is_allowed` is that check, your function that returns `True` for a permitted URL:

```python
class MyBrowser(BetaAbstractBrowserToolset20260801):
    ...

    # Registered with context.route("**/*", self._guard)
    def _guard(self, route):
        if not is_allowed(route.request.url):
            return route.abort("blockedbyclient")
        route.continue_()
```

The TypeScript SDK version reads `route.request().url()` and calls `route.continue()`. WebSocket handshakes, service-worker requests and redirect hops don't reach this hook.